**Q: A colleague insists that CMEK setup on Claude Platform is strictly a click-through job in the browser. True?**

Your colleague is mistaken. For customer-managed encryption keys (CMEK) backed by AWS KMS, Claude Platform gives you two routes for adding the key and attaching it to a workspace. One is the Claude Console, through **Encryption keys** on the Data retention page. The other is the Admin API, which lets you script that part of the setup.

In both cases the key has to exist in AWS KMS first, with a key policy that gives Anthropic's IAM role access. Be careful with automation: attaching a key to a workspace can't be undone, and the key can't be removed or swapped afterward.